Viktor has inherited an old Python script built on the Claude Agent SDK. Its list of blocked tools contains `"Task"`, with a comment saying that this keeps the agent from handing work to helper agents. He is moving the project to a current SDK release, and the newer examples that he finds have no such entry.

The tool was renamed. In the Claude Agent SDK, the subagent tool is called `Agent`, and it was called `Task` before claude-agent-sdk 0.2. On version 0.2 or later, Viktor should write the new name in the `disallowed_tools` parameter of `ClaudeAgentOptions`:

```python
options = ClaudeAgentOptions(
    model="claude-opus-5-5",
    disallowed_tools=["Bash", "Agent", "WebSearch", "WebFetch"],
)
```

This four-item list is the one that the Claude Cookbook observability agent example uses to keep an agent on its MCP (Model Context Protocol) server tools alone.